**Q: I use fullscreen rendering in Claude Code. A command list popped open while I was typing mid-sentence. If I hit `Enter`, does it replace my text with a suggestion?**

It doesn't. In fullscreen rendering, typing `/` plus a few letters partway through a prompt (for example `run the tests, then /com`) opens the matching commands as a list, but no row starts out highlighted. With nothing selected, `Enter` sends your prompt just as you typed it.

To accept a suggestion, you have to choose one:

- `Tab` inserts the top match.
- The arrow keys select a row, and `Enter` then inserts that row.

Remember that Claude Code itself runs a command only when the command starts your message.